**Q: I committed our team's plugin to `.claude/plugins/` in the repo so that everybody would get it, but Claude Code acts as if it isn't there. Did I get the folder structure wrong?**

The location is the problem. Claude Code never scans a project's `.claude/plugins/` directory, so nothing you put there will load. A repository can share a plugin in two ways. You can list it under `enabledPlugins` in the project's `.claude/settings.json`, or you can move the plugin directory, including its `.claude-plugin/plugin.json`, under the project's `.claude/skills/`.

Content that comes from the repository also needs trust, so each collaborator has to accept the workspace trust dialog for that folder before a project-scope plugin loads.